**Does `run_tools_eagerly` run browser actions in parallel or skip my approval step?**

Neither. Early start, set with `run_tools_eagerly=True` and `stream=True` on the Python SDK's tool runner (TypeScript: `runToolsEagerly: true` and `stream: true`), shifts only the moment a call to the beta browser or computer toolset may begin.

Your URL policy, file policy, and `confirm` approval callback are still called before a call runs. The difference is that `confirm` may be invoked while Claude's response is still streaming.

Ordering is unchanged too. A toolset runs its calls one at a time, in the order Claude wrote them, and a failed call still stops that toolset's later calls in the same turn.